Site photos, PDF floor plans, plain-text inspector notes and one analyst's Jupyter notebook all land in the same folder at a construction-estimating company. The developer has started sketching a separate loader for each format so that an estimating agent can look at them.

One built-in tool covers all four. The `read` tool in `agent_toolset_20260401`, the prebuilt toolset of Claude Managed Agents, reads a file from the local filesystem, including text, images, PDFs and Jupyter notebooks. It can be enabled alongside `glob`, which matches file names by pattern:

```json
{
  "type": "agent_toolset_20260401",
  "default_config": { "enabled": false },
  "configs": [
    { "name": "read", "enabled": true },
    { "name": "glob", "enabled": true }
  ]
}
```

`read` works on local files; content at a URL is the job of `web_fetch`. Anthropic runs `read` on the session's container in `cloud` environments, whereas in `self_hosted` environments the developer's worker supplies and runs the file tools.